A to-do list hangs beside the desk of a developer at a yarn and knitting shop: warn us about stock, clean up thin product pages, help draft the autumn ads. She wants one assistant for the lot.

The merchant agent in Claude for commerce, an open-source reference blueprint, organizes this work into five skills: performance insights, inventory and operations, catalog and listings, pricing and promotions, and marketing campaigns.

Her three items map onto its abilities. For stock, it presents a daily digest of what needs attention, including low stock, slow movers, and order exceptions. For product pages, it improves listing content and fixes catalog data, working from material the operator supplies, such as the shop's supplier notes. For ads, it drafts campaigns with audiences, placements, and budget. Any resulting write is staged and applies only after a person approves it outside the chat.